**`combination.weights` in `$rankFusion`**

`combination.weights` is the setting that biases the `$rankFusion` hybrid search (MongoDB 8.0+) in the Claude Cookbook's MongoDB Atlas recipe for Claude Managed Agents. As written, the recipe's Python builder `build_rank_fusion_pipeline` omits it, and its two input pipelines, "vector" and "lexical", each get a uniform weight of 1. Adding the setting to the `$rankFusion` stage tilts the fused ranking toward semantic or lexical matches. Each `w` stands for the weight chosen for that pipeline:

```python
"combination": {"weights": {"vector": w, "lexical": w}}
```